The `thinking` field is where a Claude API developer sets up thinking, Claude's reasoning before an answer. Each Claude model has its own behavior for each value of the field, and there are defaults for how thinking is displayed. In a tool loop, one assistant turn runs with a single thinking setting, so code should let the turn finish and change `thinking` only for the next turn.